**An alert for a check that never produced a verdict**

Jamal's monitoring bot at a Claude Enterprise company raises an alarm whenever an uploaded package has any explanation attached to its scan. Some alarms concern scans that simply failed to run.

In the Claude Plugins API, read `content_scan.status` first. When it is `errored`, `reason` is not a finding; it says why there is no verdict:

- `scan_invalid_archive`: rerunning will not help, so change the files and store a new version.
- `scan_did_not_finish`: retry the scan in claude.ai if it offers a retry.
- `scan_unavailable`: read the version again later, then retry in claude.ai if offered.

If these steps do not help, contact support. A null `reason` on an errored scan means a compliance configuration ruled out the scan. Requests sending `anthropic-beta: ce-plugins-2026-09-01` get hyphenated values. Claude Console organizations and those with HIPAA readiness enabled lack this API.